Aisha has just taken over as systems administrator at a nonprofit. Her predecessor blocked requests for some integrations in the Anthropic organization but left no notes, and she wants to find out which ones are affected.

The Anthropic Python SDK reads connector request blocks through the beta resource `client.beta.organization.connector_request_blocks`. For the overview, `list(**params)` calls GET /v1/organizations/connector_request_blocks and returns a `SyncPageCursor[BetaConnectorRequestBlock]`, a page of blocks. For a single one, `retrieve(directory_connector_id, **params)` calls GET /v1/organizations/connector_request_blocks/{directory_connector_id} and returns a `BetaConnectorRequestBlock`. A block is addressed by its `directory_connector_id`.

Using her SDK client as `client`, Aisha runs:

```python
all_blocks = client.beta.organization.connector_request_blocks.list()
block = client.beta.organization.connector_request_blocks.retrieve(
    directory_connector_id
)
```